Priya maintains a small terminal coding assistant for her company. Today she pastes each team's written procedures into one giant prompt by hand, and she wants a standard way to plug in packaged know-how instead.

The fit is Agent Skills, an open standard in which a skill is a directory holding a `SKILL.md` file. Adding Agent Skills support to an AI agent or development tool means handling a full lifecycle of four jobs: discovering the skills, telling the model about them, loading their content into context, and keeping that content effective over time.

Before she writes any code, Priya should be familiar with the Agent Skills specification. It defines the `SKILL.md` file format, the frontmatter fields, and the directory conventions, and the integration work assumes that knowledge.